**How do I tell if prompt caching survives our LLM gateway for Claude Desktop traffic?**

Read the usage fields that the gateway returns or logs for Claude Desktop on 3P (third-party) traffic, and look at `cache_read_input_tokens`. Judge it from the second request of a session onward: after the first request, the value should be well above zero on most requests.

If `cache_read_input_tokens` is zero on every request, review the gateway's request transformation and caching settings. The behaviors to look for are stripping the `cache_control` breakpoints that sessions send with each turn, and changing the system prompt or tool list between requests. Either makes the provider reprocess the whole conversation each turn at full input-token cost.